**Who approves when the customer stays put?**

Someone with the Admin or Billing role in the already linked Claude organization does, using the same user profile, and only if the app still needs an approval. The connection itself stays in place. Had the customer preferred to switch, the developer would follow the procedure for moving a customer to another organization instead. This fork appears in the linked billing beta of Claude Platform OAuth after a profile connected elsewhere draws the error `user_profile_already_linked`.